# How to make an animated explainer with Claude Motion

Claude Motion builds an animation from a prompt, and the result plays like a short video. Anthropic announced it in beta on October 8, 2026 for Team and Enterprise plans. Claude Dashboards, announced in beta the same day, has wider availability and covers paid plans.

1. **Bring up Motion.** Typing "/motion" in the Claude message box brings up the Motion option.
2. **Describe the animation.** Anthropic's examples include turning a quarterly report into a 30-second explainer for an all-hands, adding motion to a chart in a board deck, and making a product walkthrough for customer onboarding.
3. **Revise it.** Adjust the animation in the editor, or ask Claude to make the change. Any word, number, or timing is open to editing, because Claude writes code that animates your text, charts, shapes, and images.
4. **Download it.** The animation saves as an MP4 file.
5. **Continue in another tool if needed.** An animation can be opened in Adobe, Descript, HeyGen, Higgsfield, invideo, Luma AI, or Runway. Canva and Captions were listed as coming soon in the October 8, 2026 announcement.

One limit shapes what to ask for in step 2. Motion is built for explaining your own work, and it does not use a video generation model. Its output therefore contains no generated footage and no AI-generated people.